The sample OOM runbook in Anthropic's claude-cookbooks repository (`managed_agents/example_data/sre/runbooks/oom.md`) opens with a "Symptom" line describing how an out-of-memory (OOM) kill shows itself in Kubernetes. It names three signs. The container exits with code 137, `OOMKilled` appears in the pod events, and the application logs contain heap-exhausted errors. The runbook is example data for the Claude Managed Agents cookbooks, and its triage steps follow directly after this symptom list.